**From scattered AI experiments to a governed fleet of agents**

Scattered experiments were the starting point of one organization's AI adoption, and a governed fleet of specialized agents was the result, as the Claude Resources page describes it. The product used to make that shift was Claude Managed Agents. The organization in question is ABC Legal, which the page says turned every employee into a builder.